**Corporate CLA for the Anthropic Terraform provider**

The Corporate CLA is the Contributor License Agreement that an employer signs. According to the CONTRIBUTING.md file of the Anthropic Terraform provider (GitHub repository anthropics/terraform-provider-anthropic), it comes into play under two conditions together: a person is contributing on behalf of their employer, and that employer may have rights in the contribution. In that case the employer should sign the Corporate CLA. It is arranged by contacting opensource-cla@anthropic.com.